A trivia-night app handles every failed Claude API call identically: it waits a moment, tries again, and eventually shows "Something went wrong." On busy evenings the message appears more often, and the logs record nothing except the word "error."

Two references turn that catch-all into proper handling. The Claude API's HTTP error codes, what each one means and the guidance on retrying are at `https://platform.claude.com/docs/en/api/errors.md`. The developer logs the status code of each failure and follows the retry guidance found there.

The busy-evening pattern calls for the second reference, `https://platform.claude.com/docs/en/api/rate-limits.md`, which holds the current rate limits. Limits are listed by tier and by model, so the developer needs both the organization's tier and the model that the app calls to find the figure to compare with peak traffic.